Program requirements for Enterprise Frontier Safeguards (EFS), in beta on Claude Platform, can appear in the Verification Portal for confirmation before you accept the terms:

- Respond to Anthropic's alerts within 48 hours and report back within 7 days.
- Use phishing-resistant multi-factor authentication.
- For **Internal use** (only your team uses Claude), separate traffic with workspaces within 2 weeks.
- For **Customer use** (people outside your business use your product or service), separate traffic with user profiles before serving customers.

Your Anthropic account team or Anthropic support can explain what a requirement covers.